**The smallest entry that lets Claude wait, and what can be added**

Two constant values are all that a Claude API request needs in `tools` to let Claude wait for a slow tool's result:

```json
{ "type": "wait_20261101", "name": "wait" }
```

This is the wait tool. Two more fields can join it, for four in all. A ceiling on a single wait goes in `max_wait_seconds`, a whole number of seconds no lower than `1` and no higher than `86400`, which the application enforces because the API doesn't. `cache_control` may also be set, with the behavior that it has on other tools.